**Briefing: ToolUniverse in the Claude marketplace**

ToolUniverse is a plugin listed in the Claude marketplace on claude.com, at https://claude.com/marketplace/plugins/tooluniverse. Its listing is short and gives three pieces of information: a tagline, a developer tier and a list of what the plugin includes.

*Tagline.* Directly under the plugin's name, the listing describes it in one line: "Democratizing AI scientists with ToolUniverse." This phrase is the listing's own description of the plugin.

*Developer tier.* The listing shows the developer tier "Verified." The marketplace explains the label in these words: "Verified plugins come from developers whose identity Anthropic has verified." As defined there, the label is a statement about the developer behind ToolUniverse, namely that Anthropic has checked who that developer is.

*Contents.* Under the heading "What's included," the listing has one entry. It reads "Github.com," it is marked as a connector, and it carries the label "Runs on your computer." The connector that comes with ToolUniverse therefore runs on the user's own machine.

A colleague who asks for a summary of the listing could be told this: ToolUniverse is a Claude marketplace plugin with a tagline about democratizing AI scientists, it comes from a developer in the Verified tier, and it includes a connector that runs on the computer of the person using it.